**Q: I'm new to Claude's Code Review and saw Quick, Standard, and Deep. What's the difference, and do they cost the same?**

Those are the three review levels in Code Review, the GitHub pull request review feature for Claude Team and Enterprise plans. The level sets how thorough each review is, and a more thorough review costs more.

| Level | What you get |
| :- | :- |
| Quick | A lighter pass that is the fastest level, at the lowest cost |
| Standard | Balanced depth, speed, and cost |
| Deep | The most thorough pass, which takes the longest and costs the most |

Standard is the default level. An Owner or Claude Ship admin of the organization chooses which level applies.